**Fifteen seconds from a five-second timeout**

With a 5-second timeout on the HTTP client, a PHP call to Claude can still run for 15 seconds plus backoff before it gives up. The Claude API PHP SDK retries an attempt that times out, and the default allows two retries on top of the first try. The setting responsible is `'maxRetries'`, and the general bound is timeout × (`maxRetries` + 1) plus backoff. The final failure surfaces as an exception:

```php
try {
    // call made with the configured client
} catch (\Anthropic\Core\Exceptions\APIConnectionException $e) {
    // every attempt timed out
}
```